# Five misconceptions about programmatic tool calling

Each statement below is false. All concern programmatic tool calling, the Claude API feature that lets Claude invoke tools from code in a code execution container with tool version `code_execution_20260120` or later.

**"`tool_choice` can make Claude call a given tool from code."** It cannot force that. If `tool_choice` names a tool and `"direct"` is missing from the tool's `allowed_callers` (the list of permitted callers), the API answers with HTTP 400 and `invalid_request_error`. Two repairs exist: put `"direct"` in the list, or drop the tool from `tool_choice` and leave the call to Claude's code.

**"Existing tool options carry over."** Two do not. A tool marked `strict: true` for structured outputs is unsupported with programmatic calling, and so is `disable_parallel_tool_use: true`.

**"`invalid_tool_input` means the HTTP request was rejected."** This error is delivered within the response, as the `error_code` of a `code_execution_tool_result` error block. It says that the code execution tool was given invalid parameters.

**"A failed tool should go unanswered."** The application can send the failure as the `content` of the `tool_result`, for example `"Error: Query timeout - table lock exceeded 30 seconds"`. Claude's running code gets that text and can react to it.

**"Tools that take nested data can never be called from code."** The obstacle is a recursive `$ref` in `input_schema`, and removing the cycle clears it. One option is to unroll the recursion to a fixed depth, with the innermost `description` explaining deeper levels. The other is to replace the recursive property with a plain `{"type": "object"}` and state the expected shape in its `description`.